`TaskBudget` is the property of `BetaOutputConfig` through which the Claude API C# SDK expresses a task budget. Its value is a `BetaTokenTaskBudget`. Task budgets are a beta feature, so a request that carries one is made with `client.Beta.Messages.*` and not with `client.Messages.*`. In the snippet, `...` marks where the budget's own fields are filled in.

```csharp
new BetaOutputConfig
{
    TaskBudget = new BetaTokenTaskBudget { ... }
}
```